Lost reasoning in an astronomy club's observation planner gets logged under one label, "context mismatch". The planner sometimes rewrites old weather notes in the chat and sometimes moves from `claude-fable-5-1` to `claude-fable-5`, and its maintainer cannot tell which action caused a given entry.

Preserved thinking on the Claude API applies two different checks to a replayed `thinking` block, and they share the same response. The model check goes first and asks whether the current model reads blocks from the model that produced this one. The prefix check comes only afterwards and asks whether the conversation before the block is unchanged; rewritten weather notes belong here.

She can split her label accordingly. As of 2026-09-03, a downgrade to Claude Fable 5 reports each dropped block with reason `model_binding_mismatch` when the beta header is on, and carries no diagnosis header, since that header belongs to the prefix check.